Recording content in OpenTelemetry spans is something a client from the Anthropic Python SDK can be configured to do. In the dict given to `Anthropic(open_telemetry=...)`, add a `traces` entry whose value is another dict, and there set `content_mode` to the string `"content"`. The setting belongs one level down, under `traces`, and not beside `tracer_provider`.

```python
from anthropic import Anthropic
from opentelemetry.sdk.trace import TracerProvider
from opentelemetry.sdk.trace.export import ConsoleSpanExporter, SimpleSpanProcessor

provider = TracerProvider()
provider.add_span_processor(SimpleSpanProcessor(ConsoleSpanExporter()))

client = Anthropic(
    open_telemetry={
        "tracer_provider": provider,
        "traces": {"content_mode": "content"},
    }
)
```